# Field Notes: `ant` Authentication on Windows

Much shell advice for Anthropic's `ant` CLI assumes Linux or macOS. These notes cover what a developer working in PowerShell on Windows should do.

**Two ways in.** A static API key works once `ANTHROPIC_API_KEY` is set in the environment. The other route is `ant auth login`, which saves an OAuth profile, a stored login with a short-lived token.

**Where profiles go.** The directory is `$ANTHROPIC_CONFIG_DIR`. Its Windows default is `%APPDATA%\Anthropic`, compared with `~/.config/anthropic/` on Linux and macOS. Inside it, settings live in `configs/<profile>.json` and tokens in `credentials/<profile>.json`.

**PHP can look elsewhere.** On Windows, the PHP SDK before 1.11.0 reads a different folder from `ant`. The program misses the login or finds an older one, and the symptom is a 401 or a credential error. Run `ant auth status` and set `ANTHROPIC_CONFIG_DIR` to the `Config dir` it shows. The same remedy covers the Linux and macOS variant, where `XDG_CONFIG_HOME` moves `ant` to `$XDG_CONFIG_HOME/anthropic` while the Python, Java, Ruby and PHP SDKs stay on `~/.config/anthropic/`.

**Logging out needs a different command.** `ant auth logout` deletes the active profile's tokens, and `--all` deletes every profile. Starting with `ant` 2.9.0 it revokes the tokens too, at the profile's saved `base_url` or otherwise at `ANTHROPIC_BASE_URL`. A proxy or gateway named in that variable would receive them. The usual guard, `env -u ANTHROPIC_BASE_URL ant auth logout`, fails in PowerShell because there is no `env`. Use this:

```powershell
$env:ANTHROPIC_BASE_URL = $null; ant auth logout
```

Open a new window for it, because the assignment clears the variable in the window where it runs.